Splitting a Claude response into code and prose takes only string searching and slicing if the model was told to wrap its code in `<code>` tags. In Python, `find` locates each tag, a slice between them gives the code, and a slice up to the opening tag gives the prose:

```python
def extract_code_and_response(response):
    start_tag = "<code>"
    end_tag = "</code>"
    start_index = response.find(start_tag)
    end_index = response.find(end_tag)
    if start_index != -1 and end_index != -1:
        code = response[start_index + len(start_tag) : end_index].strip()
        non_code_response = response[:start_index].strip()
        return code, non_code_response
    else:
        return None, response.strip()
```

That function, `extract_code_and_response`, appears in "Using Haiku as a sub-agent", a Claude Cookbook recipe published March 13, 2024.